Tier 7 of the seven-tier access ladder in the Claude for Manufacturing plugin is the scheduled export contract. The ladder, which belongs to the plugin's `custom-connector` skill and ranks ways of getting data out of a plant system, calls this rung "the floor that always works" and the one that the rest of the plugin already assumes. Its reasoning is that a plant unable to provide an API can almost always provide a nightly CSV, since it is already producing one for somebody's Excel report.